**Q: I've run lifecycle email for years and care about drop-off more than opens. I believe the email-sequence skill in Anthropic's Marketing plugin tracks at the sequence level too. Is that so?**

It does. The "Metrics to Track" part of the `email-sequence` skill's output starts with the primary conversion metric for the sequence. Per email, it lists open rate, CTR (click-through rate) and unsubscribe rate. At the sequence level, it lists overall conversion rate, time to conversion and drop-off points. Claude is also told to recommend a review cadence, and the skill's example is "Review performance weekly for the first month, then monthly".